Rulebooks at a board-game studio get proofread by Claude, or they will once the request body is right. The developer has just created a cloud environment, whose settings sit inside a `config` object, and by analogy she wraps the model choice, instructions and tool list in a similar object.

Agents in Claude Managed Agents are shaped differently. Under the `managed-agents-2026-04-01` beta, `model`, `system` (the system prompt) and `tools` are top-level fields of the `POST /v1/agents` body, placed directly beside `name`:

```json
{
  "name": "Rulebook Proofreader",
  "model": "claude-opus-5-6",
  "system": "You proofread board-game rules for contradictions.",
  "tools": [
    {
      "type": "agent_toolset_20260401",
      "default_config": { "permission_policy": { "type": "auto" } },
      "configs": [
        { "name": "web_fetch", "enabled": false },
        { "name": "web_search", "enabled": false }
      ]
    }
  ]
}
```

The `auto` policy shown here means a tool call can pause for approval. The agent must be created before any session that uses it.